Priya runs IT for a logistics company on a Claude Enterprise plan. Her director wants to know how many colleagues use Claude from inside Slack, and she has been asking team leads to guess.

The Get Activity Summaries endpoint of the Claude API, `GET /v1/organizations/analytics/summaries`, reports that figure for Claude Tag. Each daily entry can carry three counts of Slack users active in Claude Tag:

- `claude_tag_daily_active_user_count` covers the requested day.
- `claude_tag_weekly_active_user_count` covers the 7-day rolling window.
- `claude_tag_monthly_active_user_count` covers the 28-day rolling window.

Priya needs an API key with the `read:analytics` scope. The counts include Slack users without a linked Claude account. They can be null, for example when the request filters by an RBAC (role-based access control) group, and deployments that do not offer Claude Tag reporting leave them out of the response.